**Question:** Hi! I'm fairly new to this. I have the ID of a Claude project in our organization, and I'd like to check its tags and then change them from a Go program. What should I call?

**Answer:** The Anthropic Go SDK handles this in beta through `client.Beta.Organization.Apps.Projects.Tags`. `Get` reads a project's tags with a GET request, and `Update` changes them with a POST request. Both use /v1/organizations/apps/projects/{claude_project_id}/tags and take your project's ID as the `claudeProjectID` string.

```go
client.Beta.Organization.Apps.Projects.Tags.Get(ctx context.Context, claudeProjectID string, query anthropic.BetaOrganizationAppProjectTagGetParams) (*anthropic.BetaProjectTags, error)

client.Beta.Organization.Apps.Projects.Tags.Update(ctx context.Context, claudeProjectID string, params anthropic.BetaOrganizationAppProjectTagUpdateParams) (*anthropic.BetaProjectTags, error)
```

The two methods return the same type, `*anthropic.BetaProjectTags`.